**Worked example: preparing for customer calls with a Claude Project and a Skill**

An account manager who uses the Claude apps prepares for customer calls often and wants each preparation to follow one method while drawing on details of the particular customer. The need has two parts, and each part maps to a feature.

**Part 1: the information.** She uploads customer profiles to the knowledge base of a Project, the feature that stores reference material for Claude. This makes the Project a customer hub, a standard example of what Projects are for.

**Part 2: the process.** With Code execution and file creation enabled, which Skills require, she starts a new chat and tells Claude that she wants to create a "customer call prep" skill. A Skill is a folder of instructions, scripts and resources that teaches Claude to complete a task repeatably. Claude interviews her about the workflow and generates a file, and she chooses Save skill on that file to add it to her Skills list.

**Putting them together.** A Skill can reference knowledge stored in a Project, so the "customer call prep" skill can pull from the profiles that she uploaded. The Project contributes the *what*, meaning the facts about each customer, while the Skill contributes the *how*, meaning the preparation steps. Neither feature replaces the other.

**A later need.** Suppose she next wants Claude to work in the tools she uses for her job. Connectors are the Claude feature for that: they make gathering information seamless and can give Claude the ability to take actions right inside those tools.